The Claude Code self-hosted Agent Proxy (public beta) affects when the runners of a self-hosted environment start or get replaced. For a new environment, start its runners after the proxy. For an environment that already has running runners, plan two replacements: one before you issue the first Agent Proxy key, and one when you switch runners to the egress rule that limits their outbound access. Each replacement interrupts the runners' sessions, and that can lose unpushed work.